Two kinds of Terraform runs touch a veterinary clinic's appointment-reminder assistant. A scheduled job applies changes overnight with nobody watching, and the developer sometimes tries a change from her laptop. She wonders whether both should sign in the same way.

On the Claude API, the Anthropic Terraform provider has a recommended method for each. Pipelines and other automation should use Workload Identity Federation, where a federation rule lets the job exchange its identity token for an access token that acts as a service account. A person running Terraform at a terminal should use the profile that `ant auth login` creates.

The overnight job therefore gets federation, and the laptop gets this:

```bash
ant auth login
```

Before setting up either credential, she checks which scope her resources need, since organization resources call for different access than resources inside a workspace.